Owners in a Claude Team or Enterprise organization govern connectors, which let Claude read from and act in systems such as Google Drive or Slack. They decide which connectors are available at all. They also set what each connector may do, per action, with three choices: always allow, needs approval or blocked. On Enterprise only, Owners decide which groups get which connectors.